**Q: I've been through our Ping config twice and the SCIM and SSO attributes look identical. At what point do I escalate, and what should I send?**

Escalate now. For Claude Enterprise plans and Console organizations using SCIM provisioning with PingOne or PingFederate, contact Claude's Support team when:

- SCIM and SSO attributes appear identical but people still can't access their seats.
- You need confirmation of the email Claude recorded during SCIM provisioning for specific people.
- Ghost accounts (wrong-email seats) or rogue free orgs need cleaning up.
- People hit an out-of-seats error despite available contracted seats.

Include three things in the request: your organization's domain, the affected person's email, and screenshots of your attribute mappings.